A product manager at a language-learning startup knows what she wants done with the company's Spotify ads and can explain it in a few sentences. She does not know which API requests that explanation corresponds to.

The Spotify Ads API plugin in the Claude marketplace includes an agent for this gap, named spotify-ads-request-builder. Its description gives the condition for using it: "Use this agent when the user describes an advertising task in natural language and needs it translated into Spotify Ads API calls."

Both parts of that condition hold for her. She has an advertising task stated in everyday language, and she needs it expressed as calls to the Spotify Ads API. Her input is the description of the task, and the agent's job is the translation into those calls.